**Q: I'm tuning a skill file for my Claude agent against an eval. Should the eval paste it into the system prompt or load it the way the app does?**

Both setups are valid, and they measure different things. A skill here is an instruction file that the agent reads.

- **Appended directly to the system prompt:** this isolates one question, whether the content is good.
- **Loaded through the app's real skill-discovery path:** this also tests whether the model finds the skill and uses it.

Choose the one that matches what you want to learn before you start hill-climbing, the loop of editing the file and re-running the eval. Then check that the eval runner delivers the file in the way you chose, or the scores will answer the other question.